**Before and after: revising a system prompt for the advisor tool**

A team added Claude's advisor tool (beta, type `advisor_20260301`, advisor model `claude-opus-5-6`) to the Messages API requests of a coding agent that also has a todo list tool. The executor is the model that writes the code and consults the advisor.

**Before.** The prompt, in order:

1. Role and repository conventions
2. "An advisor is available if needed."
3. Instructions for the todo list

**What was wrong.** The tool's built-in description nudges the executor to call near the start of complex tasks and when it hits difficulty. Research tasks typically need no more than that. Coding is a domain where the executor tends to under-call the advisor without system-prompt steering. Nothing in the draft said when to call, or whether the advisor or the todo list came first.

**After.** The revised order:

1. Anthropic's suggested timing block
2. The suggested advice-handling block, directly after it
3. Role and repository conventions
4. A team-written line: "Call the advisor before using the todo list tool, and build the list from its plan."

**Why this order.** The two blocks are prepended, ahead of any other sentence mentioning the advisor. They target consistent timing and around two to three calls per task. Item 4 is the funnel-in sentence: developers add their own for whichever planner-like tools the agent exposes, so that the advisor's plan feeds those tools.

**What to look for in transcripts.** On coding and agent tasks, higher intelligence at similar cost comes when the advisor reduces total tool calls and conversation length. Check for an early first call after a few exploratory reads and, on difficult tasks, a final call once file writes and test outputs are in the transcript.